**Do I need to request both scopes?**

*A teammate told me Security posture reads need `read:compliance_org_data` and `read:org_audit` together on the key. Before I ask our admin for that, is he right?*

No, one of the two is sufficient. A Compliance Access Key, the credential that the Compliance API call sends in `x-api-key`, can read Security posture results with `read:compliance_org_data` alone or with `read:org_audit` alone. The condition he may have missed is coverage: the key must also cover the organization whose ID appears in `/v1/compliance/organizations/{organization_id}/security_posture`. So tell your admin two things, namely which of the two scopes you want and which organization you plan to read. A key with a correct scope doesn't meet the requirement for an organization it doesn't cover.